Three read-only String attributes, `service`, `rbac_group_id` and `seat_tier`, each live in their own nested variant. `service` belongs to `organization_service`, `rbac_group_id` belongs to `rbac_group`, and the String `seat_tier` sits within a variant that is also named `seat_tier`. The arrangement holds under `items.scope` and again under `items.source`. All of this is schema for `anthropic_effective_spend_limits`, a data source in the Anthropic Terraform provider (public beta).